**Q: In a Claude Managed Agents session, who actually gets to ask the advisor, and when? I assumed it was a tool that could only run between turns.**

Both assumptions need correcting. In Claude Managed Agents, the advisor (beta), a higher-intelligence model that supplies strategic guidance, is configured as part of the agent rather than as a tool definition. You enable it in the agent's `multiagent` block:

```
"advisor": {"type": "enabled", "model": ...}
```

With that setting in place, the session's primary thread is the one that consults the advisor model, and it can do so mid-turn, while work is still under way. The tool-definition form, type `advisor_20260301` in `tools`, is how the Messages API adds an advisor. In Managed Agents the resulting advice is delivered as thread events on the session's event stream.